**Finding out whether a plugin hook works in Claude Code**

A hook in a Claude Code plugin matches an event, so testing it means making that event happen. If the hook is a `PostToolUse` hook, asking Claude to edit a file is one way to set it off. The place to look afterward is the debug log. Enable debug logging before you trigger the event, and read the log once the event has occurred.